**I'm new to Claude Code in VS Code. If I click one thinking block, does it expand every thinking block in the chat?**

Not in the new look, the updated appearance that the extension offers alongside its old look. Claude Code 2.1.336 changed a click on a thinking block in the new look so that it opens only the block you clicked.

To act on all of them together, press Ctrl+O, which opens or closes all thinking blocks. For example, in a chat with several thinking blocks, a click on the third one opens the third alone, while Ctrl+O opens the whole set or closes it again. The change is stated for the new look only.